Testers at a customer support company file two odd reports about the video help desk on their website. For some of them the meeting window hangs, and for others the buttons appear in the wrong language.

Both symptoms point to one cause in the Zoom Meeting SDK for Web, which the help desk is built on. According to the troubleshooting guide in the Zoom plugin for Claude, `init()` was called before the language had loaded. The remedy is to request the language with `ZoomMtg.i18n.load('en-US')` and to initialize only inside the callback passed to `ZoomMtg.i18n.onLoad`:

```javascript
ZoomMtg.i18n.load('en-US');
ZoomMtg.i18n.onLoad(() => {
  // ONLY init after language is loaded
  ZoomMtg.init({ ... });
});
```

The developer on the ticket searches the code for a `ZoomMtg.init` call sitting outside that callback and moves it in, so the SDK starts only once its language is ready.